**Q: What gets recorded for each risk in the privacy-legal plugin's default PIA, and which individual rights does it check?**

The default Privacy Impact Assessment template in the pia-generation skill, from Anthropic's claude-for-legal repository, logs risks in a table with these columns:

```markdown
| # | Risk | Likelihood | Impact | Mitigation | Status | Owner |
```

Likelihood and impact are each rated L/M/H. The mitigation is a specific control, the status is Done, Planned or Gap, and the owner is a named person. An assessment of residual risk after mitigations follows the table.

A separate data subject rights table lists five rights: access, deletion, correction, portability and objection. For each one it records whether the right can be exercised and how.